On a hotel network the night before a demo, freelance developer Lucía finds that Claude Code isn't answering. She can't tell whether the Wi-Fi is blocking requests or something is wrong on her laptop, and she has been poking at addresses by hand to find out.

Claude Code's `claude doctor` command can answer the network question. Version 2.1.331, released November 23, 2026, added an API connectivity section to it:

```bash
claude doctor
```

That section reports whether the API can be reached, together with the HTTP status or the error. The check doesn't always run, and when the connection wasn't tested the section says why. If Lucía sees no such section, `claude --version` will show whether her installation is older than 2.1.331.